Aura Intelligence transformed its machine learning (ML) pipeline with Claude in Amazon Bedrock. The traditional structure required multiple specialists, and in the new system a single engineer can manage the entire process. Anthropic's case study adds that Claude eliminated the four to five engineering sprints previously required for fine-tuning. The solution also enabled automated quality assurance (QA) processes, with AI-powered pipelines ensuring consistent accuracy at scale.